**Comparing reported spend with the cap in your own code**

Client code that compares a Claude Managed Agents (beta) session's reported spend against its budget is working with an approximation. The platform decides when to pause from the exact amount consumed at public list rates, with no rounding, while what it shows you has been rounded to the nearest whole cent. The two may differ by up to half a cent either way. That displayed number is `list_cost`, and it appears on the session and on its events.